**One hillclimb test case uses a PowerPoint deck as input. I don't see a slides type anywhere, so what do I call it?**

Call it `file`. The hillclimb state schema (v2) allows nine values for an `Attachment`'s `kind`: `image`, `svg`, `html`, `pdf`, `json`, `text`, `code`, `file` and `url`. The `file` kind is the catch-all for docx, pptx and anything else without a kind of its own.

```json
{ "kind": "file", "ref": "inputs/roadmap.pptx", "alt": "Roadmap deck" }
```

In `report.html`, a `file` attachment is shown as a download/open chip, so readers open the deck from there. Attachments of kind `url` get the same chip, and both have the Hide/Show toggle that every kind has.